**Q: Skill names in Claude's Legal Clinic plugin?**

The Claude marketplace listing for Legal Clinic includes these six: build-guide, client-comms-log, client-intake, client-letter, cold-start-interview and customize. Three of them deal with configuration. The cold-start-interview skill is the professor's one-time setup, customize changes a single part of the clinic profile afterward, and build-guide helps a supervisor author a practice-area guide. The other three deal with clients: client-intake runs structured intake, client-letter produces routine correspondence from templates, and client-comms-log records communications for each case.